**Organizational security measures at Anthropic**

Organizational security is the category of Anthropic's measures that includes annual security and privacy training for all employees, regular security assessments, comprehensive system inventory management, and secure company device management policies. These measures help protect the data of consumer Claude users on plans such as Free, Pro and Max, and of accounts on those plans when they use Claude Code. The published list is not exhaustive.